**Joining with an empty password in Zoom's React Native Meeting SDK example**

A join attempt with a blank password is stopped by the code of the example app for Zoom's React Native Meeting SDK wrapper, even though its interface says "Password Optional". At the type level the wrapper treats `password` as an optional field, and the meeting's configuration determines the runtime behavior. The partner-built Zoom plugin for Claude, in the anthropics/knowledge-work-plugins GitHub repository, lists this in its "Deprecated and Contradictions Notes" under the heading "Example UX vs API shape mismatch".